**Main types in the Claude Agent SDK for Python**

`ClaudeAgentOptions` is the type that holds configuration options in the Claude Agent SDK for Python. Four more types, `AssistantMessage`, `UserMessage`, `SystemMessage` and `ResultMessage`, are message types. `TextBlock`, `ToolUseBlock` and `ToolResultBlock` are content blocks. The message and block types are used with `isinstance`, as in this loop that prints the text of assistant messages.

```python
from claude_agent_sdk import query, AssistantMessage, TextBlock

async for message in query(prompt="Hello Claude"):
    if isinstance(message, AssistantMessage):
        for block in message.content:
            if isinstance(block, TextBlock):
                print(block.text)
```